Last month, someone on a podcast-production team added a network policy so that more pods could resolve names. Upgrade day is near, and nobody knows whether the agents' sandboxes will still boot.

Self-hosted Claude Managed Agents on Kubernetes runs startup checks: a sandbox refuses to start if it can connect to an address that should be blocked. In the `closed` or `gateway` egress mode, run those checks by hand before upgrading. Pick a running sandbox pod in which no session has run a command, and repeat this for every address and port that your mode tests, such as `1.1.1.1` on 53, 80, and 443:

```bash
kubectl -n cma exec <pod-name> -c worker -- nc -z -w 3 <address> <port> && echo reachable
```

`reachable` means the startup check would fail. For a blocked address, `kubectl` reports only the exit code. An error about the pod or `nc` itself means the test didn't run.